A marketing lecturer deducted points from a polished campaign plan because the student showed nothing of how she had worked with AI. The student was upset, since the brief had described only the final plan. The lecturer had been grading the working method without ever saying so.

The principle he missed is pedagogical transparency, from Claude Academy's Teaching AI Fluency course. The lesson "Designing assignments for AI Fluency" describes it as being clear about assessing the collaboration process, not just outputs. Applied here, the lecturer tells students plainly that how they collaborate with AI is being assessed along with the plan they produce, for instance by stating it in the brief. The lesson also poses a reflection question he can use to prepare: "How will you communicate the value of process and reflection to students?"